# Worked Example: Tidying a Claude Pro Chat History

Dana has a Claude Pro account, one of Claude's consumer plans alongside Free and Max. After a month of planning a kitchen renovation with Claude, she wants one useful conversation to be easy to recognize, and she no longer needs several others.

**Renaming the one to keep.** The conversation with her cabinet measurements deserves a clearer title. Dana navigates to it and clicks the conversation's name at the top of the screen. Options appear, and she selects "Rename" so that she can call it "Cabinet measurements".

**Deleting a single conversation.** Next she opens a conversation about a paint color she decided against. She clicks its name at the top of the screen, just as before, but this time picks "Delete" from the options.

**Deleting the rest together.** Five more conversations, all about tile she did not buy, remain. Opening each one separately would mean repeating the same clicks five times, so Dana uses bulk deletion. She hovers over the left side of her window and selects "View all", which takes her to Recents. There she hovers over the first tile conversation, checks the selection box that appears, and does the same for the other four. With all five selected, she clicks "Delete Selected".

Dana used two places in the interface. The conversation name at the top of an open conversation handled the rename and the single deletion, while Recents, reached through "View all", handled the group of five.